**Q: `max_tokens: 0` plus `thinking: {"type": "enabled", "budget_tokens": 1024}` on Claude Haiku 4.5. Valid warm-up request?**

No. A Messages API request with `max_tokens` set to 0 can't have a thinking budget. The budget rules show why: `budget_tokens` must be at least 1,024 and also less than `max_tokens`, and no number satisfies both conditions when `max_tokens` is 0.

As a result, cache pre-warming doesn't work with extended thinking, the deprecated mode that `thinking.type: "enabled"` and `budget_tokens` switch on. Choosing the smallest allowed budget, as your request does, doesn't get around it. The restriction comes from the budget itself, so it holds for Claude Haiku 4.5 and for the other models that accept extended thinking.